Each model in scvi-tools 1.x has its own setup method, called on the model class with the dataset `adata`. The Bio-Research plugin's environment reference shows scVI taking `layer` and `batch_key`, scANVI adding `labels_key`, totalVI taking `layer` and `protein_expression_obsm_key`, and PeakVI taking only `batch_key`. For scVI, the model is created after setup.

```python
# scVI
scvi.model.SCVI.setup_anndata(adata, layer="counts", batch_key="batch")
model = scvi.model.SCVI(adata)

# scANVI
scvi.model.SCANVI.setup_anndata(adata, layer="counts", batch_key="batch", labels_key="cell_type")

# totalVI
scvi.model.TOTALVI.setup_anndata(adata, layer="counts", protein_expression_obsm_key="protein")

# PeakVI
scvi.model.PEAKVI.setup_anndata(adata, batch_key="batch")
```